The reach of the effort parameter on Claude Fable 5.2 (`claude-fable-5-2`) goes past thinking depth: it is also the control for latency and for cost. Changing the level therefore affects how long a response takes and what it costs, along with how much the model thinks. The level is meant to be chosen for each workload separately. Its Claude API default on this model is `high`.